**Design note: how Claude Code's agent view lays out its list**

Agent view is the research-preview screen, opened with `claude agents`, that shows Claude Code background sessions as rows. Its layout keeps sessions that need you near the top.

**Group order.** `Ready for review` and `Needs input` sit above `Working` and `Completed`. These headers aren't a one-to-one copy of session states. A session lands in `Ready for review` when it has an open pull request that needs review or has failing checks. `Completed` is a mixed group that gathers finished, failed and stopped sessions, so a row under that header didn't necessarily succeed.

**Alternative grouping.** `Ctrl+S` switches the list to grouping by directory. Claude Code remembers the choice across runs, so you don't need to repeat it each time you open the view.

**Vertical space.** The live groups get room first, and `Completed` fills whatever height remains. Completed sessions that don't fit fold into one `… N more` row. On a short terminal the header shrinks to a single summary line, which keeps sessions that are working or need input visible.

**Bulk removal.** Group headers also act as targets for deletion. `Ctrl+X` on a header deletes every session in the group after a confirmation, skipping any session that Claude Code refuses to delete. Used on `Completed`, it removes failed and stopped sessions along with finished ones. A deleted session's conversation transcript remains on your local machine, and you can reach it from your shell:

```bash
claude --resume
```